A prompt for an agent in Claude Managed Agents (beta) is wrapped in three layers before it is sent. The words go into a text block. The block goes into the `content` array of an event whose type is `user.message`, which marks a user turn. That event goes into an `events` list. The Anthropic Python SDK method that accepts the list, together with the ID of the target session, is `client.beta.sessions.events.send`.

```python
block = {"type": "text", "text": "Write a function that reverses a string"}
turn = {"type": "user.message", "content": [block]}

client.beta.sessions.events.send(session.id, events=[turn])
```